**Handover memo: computer use deployments across four platforms**

To the incoming owner of our desktop automation service:

We run Claude's computer use feature (Claude driving a desktop by screenshot, mouse and keyboard) on the Claude API, Google Cloud, Amazon Bedrock and Claude Platform on AWS. Three tool versions show up in our configs: the current computer toolset `computer_toolset_20260801`, and the earlier tools `computer_20251124` and `computer_20250124`. Whether an earlier tool works depends on the model and the platform together, so check both before editing a deployment.

**Claude Opus 5.5 and Claude Sonnet 5.5.** On the Claude API and Google Cloud, the toolset is the only form these two accept, and `computer_20251124` gets a 400. Amazon Bedrock still lets them use `computer_20251124`, so a Bedrock config can't be copied to the other two platforms as it stands.

**Claude Fable 5.2 and Claude Mythos 5.2.** Both take the toolset wherever computer use is offered, and for Claude Fable 5.2 that includes Claude Platform on AWS. They reject `computer_20251124` everywhere except Amazon Bedrock. Be careful with the two AWS names: the exception is for Amazon Bedrock only and does not extend to Claude Platform on AWS.

**Claude Opus 5.6 and Claude Sonnet 5.6.** The Bedrock exception stops here. The earlier computer use tools return a 400 for these models on Amazon Bedrock as well, so they need the toolset.

**The oldest entry.** If you find `computer_20250124` paired with Claude Sonnet 5.5, Claude Fable 5.2 or Claude Mythos 5.2, changing platforms won't rescue it. No platform accepts that tool for those three models, Bedrock included.